To make every contiguous block of √n rows or columns have its forbidden positions distributed over all residue classes mod √n, one can split the items into √n groups, give each group its own residue class mod √n, and reverse the order inside each group. This recipe is meant for problems constrained to one position per row and one per column. It is the "What to try" suggestion of the math-olympiad skill's "spread vs cluster" pattern, found in `known_constructions.md` in anthropics/claude-plugins-official.